Rosa is drafting the cutover email for a research group moving from Claude Desktop on a cloud provider to Claude Enterprise. Her draft says to open the app, sign in, and adjust personal settings whenever convenient. The group's Anthropic account team has confirmed that the migration of memory, which copies memory notes and project memory, is on for the organization.

The email needs a step at the top. Each researcher's memory should be on before they first open Claude Enterprise, so anyone who doesn't have it on already should enable it at claude.ai in a browser first. Timing is the reason: with **Chat and Cowork unified** on, Claude Desktop can begin moving migrated projects to the user's Claude account within minutes. A project that moves while the user's memory is off goes without its memory, which stays in Claude Enterprise on the computer.